The CLAUDE.md of the "Ship Your First Managed Agent" workshop sets two safety rules for Claude Code. First, the API key is never to be printed, logged or pasted, and never placed in a prompt, an event or a resource. Second, Claude Code does not delete or archive anything through the API itself. The workshop provides a script that does that safely:

```
python cleanup.py
```